Someone running automations in GoHighLevel may want to know what those automations actually do, catch errors before a customer runs into them, or get a working workflow from a short description. The Claude marketplace lists a plugin for these three needs, and its listing promises plain-word explanations, early detection of mistakes and workflows built from a simple description. The plugin is called Workflow Builder for GoHighLevel.